# Updating a Claude Code self-hosted runner to 2.1.339: a checklist

Claude Code is Anthropic's agentic coding tool. Version 2.1.339 marks two changes to its self-hosted runner as breaking, and both call for work before the update.

1. **If you run with `--trust-workspace false` (breaking).** Before updating, put what sessions need into the host's `settings.json`: the allow rules, the folders written as full paths, the sandbox hosts and the model.
2. **If config is mounted read-only from a Kubernetes ConfigMap or Secret (breaking).** The runner now reads that config differently, so review its settings, rules, hooks and `env` first. Hook scripts need `defaultMode: 0755`. Any step that links or copies the config into sessions should add only the files that are absent.
3. **If a wrapper script passes on a fixed list of variables.** The list now needs these three:

```
SESSION_INGRESS_URL
CLAUDE_RUNNER_API_BASE_URL
CLAUDE_CODE_RUNNER_FORWARDER_ORIGIN
```

4. **If you use HTTP hooks.** On runners that use `--proxy-authorization-*` with the Bash sandbox on, these hooks are sent differently, so list each hook's host in `sandbox.network.allowedDomains`. The same instruction applies behind a company proxy with the Bash sandbox on.
5. **Check the machine itself.** The binaries for every platform are now compiled ahead of time. They ignore `BUN_INSPECT` and most `BUN_OPTIONS` flags, and on Linux and macOS they need a stack limit of at least 540 KB. On Linux, Claude Code may fail to start with `vm.overcommit_memory=2`, at some `ulimit -d` values under 7 GB, or as x64 under Rosetta with its cache on.